Marcus maintains one agent server for his team and is moving a copy of it to a public address that needs a password check. He's tempted to fork the server file, keeping a locked version for the public copy and an open one for the copy on his own machine.

No fork is needed with the Claude Cookbook recipe "Hosting your agent", which deploys a Python Claude Agent SDK agent to Docker, Modal and Kubernetes from one image. Its `server.py` enforces a bearer token only when the `AGENT_AUTH_TOKEN` environment variable is set.

On Modal, `modal_app.py` generates the token and sets that variable, so requests must carry `Authorization: Bearer <token>`. The Docker and Kubernetes tiers are unaffected, because without the variable the server does no token check. Those two tiers assume an authenticating gateway sits in front of the agent.